**Q: We have a vacancy and nothing written yet. What can Claude Cowork actually produce before we start interviewing?**

Claude in Claude Cowork can build a hiring packet, meaning the set of materials you use to fill an open role. In the Claude Academy nonprofit tutorial "Hire and onboard a new team member with Claude," that packet has three pieces:

- the job post
- an interview guide
- a screening rubric

The example role there is a development associate, and an operations manager is the one filling it. So instead of asking only for the posting, you can have Claude Cowork prepare the interview guide and the screening rubric as part of the same packet.